**`Environments`, `Sessions`, `Vaults` and `MemoryStores` in Go**

`Environments`, `Sessions`, `Vaults` and `MemoryStores` are four Claude Managed Agents (beta) resources under `client.Beta` in the Go SDK, and each has the same six methods. Python and TypeScript expose them as `client.beta.environments`, `sessions`, `vaults` and `memory_stores`.

```
Go:                  New    / Get      / Update / List / Delete / Archive
Python / TypeScript: create / retrieve / update / list / delete / archive
```

Agents differ from these four in having no delete method.